Anthropic's December 14, 2026 announcement of Claude Home Screen widgets presented four example widgets along with the prompts used to make them. Meeting prep shows what to know before the next meeting, with a button to join. Launch countdown counts down to a launch and lists the remaining tasks. Store orders, on Android, lets the user scroll through a store's orders and ask Claude questions about them. Pickleball scoreboard tracks wins and losses on a retro scoreboard. Anthropic said users can start with the same prompts, though their widgets may look different.